**My code crashed reading `stats` on a Bedrock session thread because it was null. Why would that happen?**

The thread had not run yet. In the beta Managed Agents API on Amazon Bedrock, both `stats` and `usage` on a session thread object stay null until the thread first runs, so handle null for each. Once populated, `stats` holds timing statistics for the thread, with fields such as these:

```json
"stats": {
  "active_seconds": 0,
  "duration_seconds": 0,
  "startup_seconds": 0
}
```

The `usage` field is different in purpose: it reports cumulative token usage for that thread.